**Browser toolset output is untrusted**

The browser toolset, a beta class in the Claude Python and TypeScript SDKs, lets Claude navigate, read, and interact with webpages through a driver you supply. Everything a page returns through it should be treated as untrusted. Page text and screenshots are covered, and so are console entries, network entries, tab titles, and the names of downloads.